**Q: My Claude Agent SDK agent ignores my repo's CLAUDE.md. What controls whether it gets loaded?**

Setting sources control it. CLAUDE.md is the file that gives Claude persistent project instructions, and the Claude Agent SDK reads it only when the level where you keep the file is listed in `settingSources` (TypeScript) or `setting_sources` (Python). For a file that belongs to the project, include `"project"`. For `~/.claude/CLAUDE.md`, include `"user"`.

```typescript
settingSources: ["project"]
```

```python
setting_sources=["project"]
```

Default `query()` options already enable both levels, so check whether your code overrides the option. An explicit list must contain the source you need, and an empty `settingSources` array means that CLAUDE.md is not loaded at all.